**Writing our on-call runbook. List every case where a Claude Linked billing customer has to go through linking a second time.**

For per-customer OAuth tokens in Linked billing (Claude Platform OAuth, beta), plan for these cases:

- **Lost refresh token:** link the customer again.
- **Late resend:** a refresh token sent again more than 30 seconds after its first use ends the customer's connection, so a new link is required.
- **Approaching expiry:** a refresh token lasts at most 1 year from the code exchange, and refreshing doesn't extend it. Relink before it runs out.
- **Leaked token:** order matters here. Unlink the customer first, and only afterward link them again.